**Finding an app integration among many workspaces**

*Our organization has lots of workspaces and I can't remember which one owns the App Attest registration I need to kill. Must I check each one?*

One page shows them all. In the Claude Console, the App integrations page at `platform.claude.com/keys/app-integrations` lists integrations from every workspace in your organization. These are the registrations used by `.appAttest` in Claude for Foundation Models, the beta Swift package. The **Workspace** column names the workspace each belongs to, and the **Workspace** filter trims the list to a single one.

Once you spot it, open the three-dot **More actions** menu at the end of the row, select **Revoke**, and confirm. Check the row carefully first: revoking can't be undone and affects all bundle IDs in that integration.